Kwame, a property manager, has Claude gather rental listings through his own browser. He picked **Skip all approvals** for the task, but a question still appears before Claude uses a site. A coworker on a newer build sees far fewer of them. Kwame's app is Claude Desktop 20.3155 on third-party (3P).

That version treats Claude in Chrome, Anthropic's browser extension, separately. In Claude Desktop 20.3155, Claude asks before using a site in a **Skip all approvals** task unless the user turns on **Skip all approvals in Chrome**. Kwame can turn that option on himself.

Some checks remain afterward. In every mode, Claude asks before each action on a site that Anthropic rates as high-risk, and it can't use a site that his admin blocks.